A protein engineer has run binder designs on one GPU and now wants Claude Code to send each GPU step to her institute's shared cluster without disturbing anyone else's work. Binder Gauntlet, in Anthropic's anthropics/life-sciences repository, calls this Route B: each GPU step becomes one batch job that the session writes, submits with `kubectl` or `sbatch`, waits for and reads back. Its cluster guide gives six rules that she pastes into her first message:

1. Stay in the box.
2. Name, label, and remove narrowly.
3. Bounded jobs only.
4. One job per tool per batch of candidates.
5. On failure, change something.
6. Pull back tables and selected models.

The guide deliberately ships no wrapper script, so the session calls the scheduler directly under these rules. It also states that Route B is written down but not yet run on a customer's cluster.